**Q: How can you tell from an interview whether someone really cares about a problem or is only mentioning it in passing?**

Anthropic's synthesize-research skill, part of the product-management plugin in the GitHub repository anthropics/knowledge-work-plugins, answers this with four "signals of intensity," which indicate how much an issue matters to an interview participant. The first is emotional language, such as frustration, excitement or resignation. The second is frequency, or how often the participant encounters the issue. The third is workarounds, measured by how much effort the person spends working around the problem. The fourth is impact, meaning the consequence when things go wrong.